**Helpers still have names**

Elena, who builds internal tools for a publishing house, switched off cooperative team mode and then saw Claude delegate to a helper called "link-checker". She wonders whether the change took effect and whether the helper's findings will come back.

She had turned off Claude Code's experimental agent teams by setting `CLAUDE_CODE_EXPERIMENTAL_AGENT_TEAMS` to `0` in `settings.json`. A name alone doesn't show that teams are still active. With agent teams off, Claude may still name subagents, the helpers that work within a single session, and they launch as subagents instead of teammates. The name stays useful, because it keeps working as an address for `SendMessage`, the tool that carries messages between agents. Results come back as well: Claude receives each subagent's result when it completes, so the link-checker's findings reach Elena's main session.